**`claude plugin validate --strict`**

`claude plugin validate` checks a Claude Code plugin from the shell, and a clean run prints `✔ Validation passed`:

```bash
claude plugin validate --strict ./your-plugin
```

The `--strict` flag also fails the run, with exit code 1, on warnings such as an unknown manifest field or a missing `version`. Keep the flag in CI. The exception is a plugin whose author chose to omit `version` from `plugin.json`: drop `--strict` in that case, because the missing field counts as a warning.